**Making your own operation the outermost span of a Claude call in C#**

For a trace that begins at a business operation, such as summarizing issues, and descends to the Claude API, the operation needs an OpenTelemetry span that stays open while the Anthropic C# SDK runs. The Claude API span then sits in the SDK span, which sits in yours. You open the span with `StartActivity` on an `ActivitySource`:

```csharp
var source = new ActivitySource("MyService");

using (source.StartActivity("summarize_issues"))
{
    var message = await client.Messages.Create(parameters);
}
```

The setup has a second part: on the tracer provider, add `"MyService"` with `AddSource`, beside the existing `com.anthropic.sdk.csharp*` entry.